If a list inside a tab of a Claude Code dialog ignores your keystrokes, check where focus is. Lists in tab content react to keys only when they hold focus, so nothing happens in the list while focus remains on the row of tabs. The keys that carry focus from the tab row into the content, and back again, are `Up` and `Down`.